**On Kubernetes the chart handed `LLM_GATEWAY_KEY` to our servers for us. Should I expect the Compose stack to do the same?**

No, the two installs of self-hosted Claude Managed Agents differ here. Both start from the same setting, where the `credentials` block names the environment variable holding the gateway key, such as `env: { var: LLM_GATEWAY_KEY }`.

On Kubernetes, you store the key under that name in the `cma-server-upstream` Secret (another name with `earlierNames: true`), and the server chart then passes the variable to the servers. In the Compose stack, you pass the variable to the server yourself. If doing so changes `.env` or `docker-compose.yml`, run `docker compose up -d`, because a restart doesn't reread those files.